Turning audit documents into a final audit report is divided among three layers of AI agents in one Claude deployment on Google Cloud. Analyzing the documents and creating tasks falls to document processing agents, simplifying complex audit tasks falls to task breakdown agents, and compiling results into final reports falls to report generation agents. The energy company AES developed this system for its internal safety audit process.